Devraj's team restricts Claude Code to reading within its working folders. He listed a shared documentation folder in the project's committed settings, yet Claude still can't read it.

Under `permissions.blockReadsOutsideWorkingDirectories` (Claude Code v2.1.257 or later), where a directory was added matters. Directories count as working directories when they come from `--add-dir`, `/add-dir`, or `additionalDirectories` in user or managed settings. Directories added only in repository settings don't count. That covers `.claude/settings.json`, and also `.claude/settings.local.json` unless git reports that file as untracked. Outside a git repository, or when git tracks the file, Claude Code treats the local file as repository settings.

Devraj should put the folder in his user settings, `~/.claude/settings.json`:

```json
{
  "permissions": {
    "additionalDirectories": ["../docs/"]
  }
}
```

For one session only, `/add-dir` also makes the folder readable.